Releases is the reference topic that lists versions and digests for MCP tunnels in Claude Enterprise. It serves operators who run the tunnel stack, the software deployed on their own pods or hosts with Helm or Docker Compose. Upgrading a release is treated under a different topic, Migration, which also covers leaving research preview.